A monorepo developer, Wei, is puzzled. He turned on `permissions.blockReadsOutsideWorkingDirectories` in Claude Code (v2.1.257 or later) to stop reads beyond his project, and now a command that hops into one package folder, then another, asks for approval. Every path in it sits inside his project.

The cause is the shape of the command. While that setting is on, a command that the shell parser can't trace triggers a permission prompt, the same way an outside read does. Changing directory more than once or running a subshell are examples, and the prompt appears even when the command names only paths inside the working directories.

This prompt doesn't apply when the command runs in the sandbox and the sandbox enforces the block. In auto mode, the classifier model can review such commands instead, depending on Wei's connection and on server-side review.